A `ban` is a type of entry in the `enforcement_actions` array of a Claude API user profile (beta). It means Anthropic has stopped serving the end user where the ban applies and does not plan to serve them there again. Two of its fields are fixed: `action` is always `null` because the end user cannot clear a ban, and `expires_at` is always `null` because a ban has no end date. This excerpt shows those fields:

```json
{ "type": "ban", "action": null, "expires_at": null }
```